**Trying the finished ElevenLabs and Claude voice assistant**

To experience a fully functional voice assistant instead of the individual notebook steps, a developer runs the Claude Cookbook's complete Python script for ElevenLabs and Claude. It shows how the streaming optimizations carry over to a real-world application with production-quality audio handling. Launching it takes a single command, which passes the script name `stream_voice_assistant_websocket.py` to `python`:

```bash
python stream_voice_assistant_websocket.py
```